Most developers' success with Claude Code plateaus because they skip deliberate upkeep of context, the recorded project knowledge that carries over between sessions when Claude's to-do lists and plans do not. The remedy is to invest in a context layer and handle it as a project artifact: "version it, grow it, maintain it." This advice for legacy codebases comes from Skyline principal developer Brendan MacLean, drawing on 17 years of onboarding developers and more than a year of applying that method to Claude Code.